A computer science student can't remember whether she already fixed Shift+Enter for Claude Code in VS Code last semester. She has custom shortcuts she cares about and worries that repeating the fix will overwrite them.

The `/terminal-setup` command in the Claude Code CLI, which writes a Shift+Enter keybinding into the terminal's configuration file, leaves existing bindings in place. Its output tells her what happened. On the first run, she sees a confirmation such as:

```
Installed VSCode terminal Shift+Enter key binding
```

If the binding was already there, she sees a message such as:

```
VSCode terminal Shift+Enter key binding already configured
```

The second message means no change was made. She should run the command directly in VS Code's terminal rather than inside tmux or screen, because it needs to write to the host terminal's configuration.